**Edit in Claude Code missed on text that looks identical to what's in my file. It also balked at a line that shows up three times. Why so picky?**

Claude Code's Edit tool replaces `old_string` with `new_string` by exact matching, and two checks explain what you saw. First, `old_string` must appear in the file exactly as written, so one character of difference in whitespace or indentation is enough to miss. Second, `old_string` must appear exactly once.

For the line that occurs three times, Claude has two options. It can supply a longer string with enough surrounding context to identify a single occurrence, or it can set `replace_all: true` to replace every occurrence.